**I'm new to building agents on AWS and don't want to start from an empty folder. Can the AWS Agents plugin for Claude help me set up the skeleton of a project, and which frameworks does it work with?**

It can. The AWS Agents plugin, listed in the Claude plugin marketplace, provides skills for scaffolding agents, meaning setting up their starting structure. The scaffolding is done with Amazon Bedrock AgentCore, and the listing names two frameworks for it: Strands and LangGraph. Scaffolding is the first of the skill areas that the listing describes. Once the skeleton exists, the same plugin has skills for connecting tools, memory, evaluation and production hardening.